"Is there wildfire risk near me?", "Compare air quality in LA and Beijing" and "What's the weather in Tokyo?" are example requests from a plugin listing in the Claude marketplace. As that listing describes it, asking in natural language is enough, and Claude automatically displays the interactive widget that fits the request. The plugin offering this ask-and-render approach to weather information is the Tomorrow.io Weather MCP App.